A product manager at a small logistics startup has heard her engineers complain that their Claude-based agent gets sluggish late in long sessions. She wants to know whether Anthropic has released anything for this, and whether her team can try it yet.

Anthropic announced such a feature on November 2, 2026. It is called message threads, and it is new in the Messages API. On that date Anthropic said it was available in public beta on the Claude Platform. The feature lets an agent send its conversation once and then send only what is new on each turn, which reduces latency in long-running sessions. Her engineers can try it by adding the `thread` parameter to their Messages API requests. Since the November 2, 2026 release was a public beta, she should record it with that status in her planning.